**Reading `[binary frame, 512 bytes]` and other WebSocket results**

A line like `[binary frame, 512 bytes]` is the placeholder Claude gets in Claude Code when a watched WebSocket sends binary data. Text arrives as one event per message, however many lines it has. Two things end the watch: the socket closing, which hands Claude the close code, and any message over 1 MiB. Because of that size limit, choose a filtered feed if the server offers one. This is how the Monitor tool treats WebSocket watches.